**Trust and delegation in Qonto's AI agents**

Qonto provides banking and bookkeeping to more than 600,000 businesses across eight European markets. In late 2025 its 15-person AI Lab built agents into the Qonto app. Their complex missions run on Claude Opus 4.5 and Sonnet through Amazon Bedrock, while simpler steps go to smaller models, including Haiku. One of them, the operator agent, takes high-frequency work such as preparing transfers and drafting invoices.

Sophie Cornay, Business Unit Manager of the AI Lab, treats trust as the condition that must be met before an agent is worth anything to a customer. "Users need to trust your agent," she said. "Otherwise they don't delegate, and the value is when they start delegating." On this view, the benefit arrives at the moment a customer hands work over.

How far customers went was not what her team predicted. Cornay said they had thought people might begin with a very low amount, and were quite surprised to see transfers of 100,000 euros made with the agents. Her account of the behavior was brief: "when they trust, they just do it." By design, the final approval on these transfers always remains with the customer.

Delegation also shows up as a daily habit. The Claude customer case study on Qonto describes a solo entrepreneur who passes two or three new clients a day to the operator agent. The agent creates the client and drafts the invoice in one go, which gives him back half a day of admin every month.